# Pre-flight checklist before an MCP tunnel gains a cluster or host

Work through this list before touching the new machine. It applies to a Claude Enterprise MCP tunnel that already has one install (one copy of the tunnel stack) and is about to get another.

## For any new install

- [ ] **The tunnel's page in claude.ai was inspected.** A page with a **Beta** badge or **Beta token**, or without a **Connect tokens** section, belongs to a research preview tunnel. Read the guidance on upgrading from research preview before continuing.
- [ ] **Routes will match.** A request can land on any install, because whichever tunnel client is connected can receive it. Every install needs the same routes.
- [ ] **MCP servers tolerate sessions that cross installs.** Each server must accept a request whose session started through another install.

## For a cluster, using the Helm chart

- [ ] The Helm prerequisites are met, with an IP allowlist entry and outbound connections for the new cluster.
- [ ] Replica counts are chosen before the setup begins.
- [ ] A new directory is ready, and the Helm setup will be followed from start to end with the chosen count, including the steps marked as different for another install of an existing tunnel.

## For a host, using Docker Compose

- [ ] The Docker Compose prerequisites are met, including this host's IP allowlist entry and outbound connections.
- [ ] The plan doesn't run setup on the added host, and it doesn't schedule certificate renewal there.
- [ ] The name `mcp-tunnel` is free. If the host already runs a tunnel stack from a directory with that name, pick another install name. An identical name replaces the existing stack's containers and can overwrite its files.